**How to improve which tools `tool_search` returns**

This how-to is for developers running client-side tool search with Claude in Python, as in the Claude Cookbook recipe "Tool search with embeddings" (November 24, 2025), which uses `claude-sonnet-5-5` and the beta header `advanced-tool-use-2025-11-20`. The pattern is suggested for applications with over 20 specialized tools where context usage is a worry, and for those that prioritize cost and latency optimization. In such applications Claude does not see all available tools at the start. It sends a natural language query to the `tool_search` tool, and the application's code uses embeddings to match that query to relevant tools. Since the search runs on the client, the ranking is yours to change.

**Step 1: try another embedding model.** The recipe installs `sentence-transformers` and imports `SentenceTransformer` from it for embeddings. Experiment with different models, including larger ones such as `all-mpnet-base-v2`, and compare which tools come back for the same queries.

**Step 2: add keyword matching.** Hybrid search combines the semantic match with a keyword method, BM25. It is an alternative route to better search quality, and you can evaluate it on the queries from step 1.

**Step 3: bring metadata into the ranking.** Textual relevance need not be the only signal. Usage statistics, cost information or reliability scores for each tool can influence the order of results. If two currency conversion tools both match a query, for instance, cost information gives the ranking something further to sort on, which suits an application that adopted tool search with cost in mind.